**`vsdkReportTelephone`**

`vsdkReportTelephone` names the operation in the Zoom Video SDK API that gets the telephone report. Like the other four operations under the Video SDK Reports tag, it uses GET. Its path is relative to the base URL `https://api.zoom.us/v2`:

```
GET /videosdk/report/telephone
```

The entry appears in `video-sdk-api.md`, the Video SDK endpoint inventory that the partner-built Zoom plugin in anthropics/knowledge-work-plugins keeps in its rest-api skill.